The zip file move between computers in Claude Desktop (Claude for Government) is a copy, not a sync. You export your data on the old computer and import the file on the new one, and exporting doesn't take the data off the old machine. Your data stays there, so keep the old computer until you finish the move.